**Q: My friend on a personal plan has Claude's newer memory from chats, but my company account looks different. Is the new version limited to certain plans?**

The improved experience for memory from chats in Claude is available on all plans: Free, Pro, Max, Ultra, Team, and Enterprise. There is one exception. A small number of Team and Enterprise organizations still use the legacy memory experience, and your company may be among them. To check, look at your settings. Seeing **Memory** in **Settings > Capabilities**, or a **Generate memory from chat history** setting in the updated Settings layout, means you're on the legacy experience. Seeing **Settings > Memory**, or a **Memory from chats** setting in **Settings > Your Claude**, means you have the new one.